Tanium Cloud is an endpoint security and management product listed in the Claude Marketplace. Its listing carries the label "Powered by Claude" and sums the product up with the tagline "Real-time visibility and control across every endpoint". The category shown on the listing, Endpoint Security and Management, covers securing and managing endpoints, the devices that an organization runs.